**Q: Our legacy program runs on a mainframe we can't reach from our working environment. I'm guessing the Code Modernization plugin can't give us its top verdict, then?**

You guessed right. The Code Modernization plugin for Claude Code gives each module one verdict, computed by `scripts/proof_pack.py`:

- **PROVEN**
- **PARTLY PROVEN**, with a statement of what is missing
- **NOT PROVEN**, when nothing ran, something differs or a test fails

If the old system cannot run where you work, as with a mainframe program or a system that only runs in production, the old behavior can be checked only against recorded outputs. The best verdict available in that case is PARTLY PROVEN, and the report page says so plainly.